A freelance developer, Kofi, hands Claude Code long tasks and walks away from his desk. He would like his own script to run the moment Claude is done answering, and he wonders which other moments of a session he could react to.

Hooks cover this: they are commands that Claude Code runs at specific lifecycle points called events. The `Stop` event runs when Claude finishes responding, so it fits Kofi's script. Two other common events are `UserPromptSubmit`, which runs when you submit a prompt, before Claude processes it, and `Notification`, which runs when Claude sends a notification.

Kofi edits `settings.json`, picks `Stop` as the event, and provides the command that launches his script. These events, along with `PreToolUse` and `PostToolUse`, are only some of the most common ones, and Claude Code supports many more.